The active profile of the `ant` CLI is the one that Anthropic SDK clients and `ant` commands fall back on when they don't name a profile, unless `ANTHROPIC_API_KEY` is set. Signing in with `--profile` changes it. An admin who signs in this way to manage Claude API telemetry destinations therefore also changes the credentials that unnamed clients and commands pick up afterward. The sign-in output includes the name of the profile that had been active; run `ant profile activate` with that name to return to it.